Mei runs a build-automation server that speaks the Model Context Protocol (MCP). Some of its data is essential, such as the main configuration, and some is only nice to have, such as old notes. She planned a ranking in which 0 meant "first place," as in her ticket tracker.

That would reverse the meaning in MCP. The 2026-07-28 schema's `Annotations` type, which holds optional hints for clients, includes a numeric `priority` field describing how important the data is for operating the server. A value of 1 means "most important" and indicates that the data is effectively required. A value of 0 means "least important" and indicates that the data is entirely optional.

```json
{ "priority": 1 }
```

Mei annotates the main configuration with the value 1 and gives the old notes a `priority` of 0.